**Q: I'd like Claude to schedule a Zoom meeting, change its time later, and cancel it if plans fall through. Which Zoom MCP tool handles that?**

None of them does at present. According to the `zoom-mcp` skill in the partner-built Zoom plugin (anthropics/knowledge-work-plugins), the current Zoom MCP tool surface does not expose deterministic tools to create, update or delete meetings. The main server's tools are `get_meeting_assets`, `search_meetings`, `get_recording_resource` and `recordings_list`, which search and retrieve.

When a user needs explicit meeting CRUD (create, read, update, delete) operations, the skill routes the work to the plugin's `rest-api` skill, which covers Zoom's REST API. Your scheduling, rescheduling and cancelling would go that way.